Geologists at a mining consultancy wait minutes for each terrain reconstruction, and their Claude Mythos 5.1 assistant can't reply until it returns. A developer is asked to fix the silence and to write down where the fix will run.

The fix is async tools on the Messages API. The app declares the wait tool in `tools`, answers the reconstruction call right away with a `tool_result` block carrying `status: "running"`, and sends the outcome in a later message. For Claude Mythos 5.1, the supported platforms are:

- the Claude API
- both Claude Models on Google Cloud offerings (Anthropic managed, Google managed)
- Microsoft Foundry (hosted on Anthropic)
- Amazon Bedrock
- Amazon Bedrock (bedrock-runtime), through InvokeModel only, not Converse, and not in AWS GovCloud

Claude Platform on AWS and Microsoft Foundry (hosted on Azure) offer async tools but don't list this model.